**Complete conversation context in an Anthropic API request**

Complete conversation context means that one request to Claude contains the first user question, Claude's assistant reply and the follow-up user message together. With all three present, a short follow-up becomes meaningful. If the first question was "Define quantum computing in one sentence", Claude understands "Write another sentence" as a request to expand on the quantum computing definition. The Anthropic API stores no messages, so this context exists only when the application sends it.